An audiobook retailer's developer wants a dashboard tile for the current state of Anthropic's access-event history, and assumes that filling it means downloading and summarizing every entry.

One small document already holds that summary. Claude Platform's transparency log, a beta part of Access Transparency for eligible customers, has checkpoints. A checkpoint is a short text document stating three things:

- the origin, `axt.anthropic.com/<your organization UUID>`, which names the log
- the log's current size
- the root hash of the Merkle tree, which commits to every leaf (each logged event is a leaf)

It also carries a signature from one or more of the log's signing keys, so the parser should allow for several signatures.

Anthropic publishes a new checkpoint whenever the log grows. The developer reads it through the Compliance API with the retailer's Activity Feed key and scope.